**Q: Simplest correct rule for whether to delay my answer to `wait`? Claude Messages API, async tools, Python.**

**A:** Delaying the answer is called holding the call, and it takes two conditions together. At least one tool call must still be running, meaning that you answered it with `status: "running"` and it hasn't ended. The response must also call no tool other than `wait`.

```python
# both values come from your own bookkeeping
hold = len(running_calls) > 0 and len(other_tool_calls) == 0
```

If either check fails, don't hold. With nothing running, no result can arrive. With another tool call present, holding would delay that tool's first result, because one message answers every call of a response. Count a server tool call or an MCP connector call with no result among the other calls. The API doesn't report running calls, so you track them.